`anthropic.APIConnectionError`, `anthropic.RateLimitError` and `anthropic.APIStatusError` are the exceptions to catch, in that order, around a stream in the Claude API Python SDK. The first means the connection was lost and the request can be retried. The second means the caller was rate limited and should wait before retrying. The third covers other API errors and exposes the code as `e.status_code`. The `try` encloses the entire `with` block.

```python
try:
    with client.messages.stream(
        model="claude-opus-5-6",
        max_tokens=64000,
        messages=[{"role": "user", "content": "Write a story"}]
    ) as stream:
        for text in stream.text_stream:
            print(text, end="", flush=True)
except anthropic.APIConnectionError:
    print("\nConnection lost. Please retry.")
except anthropic.RateLimitError:
    print("\nRate limited. Please wait and retry.")
except anthropic.APIStatusError as e:
    print(f"\nAPI error: {e.status_code}")
```